**Two ways past `tuf refresh failed`**

`tuf refresh failed` is an error that cosign can print while you verify a Claude Enterprise MCP tunnel release. You can resolve it in either of two ways. One is to allow the connection to `tuf-repo-cdn.sigstore.dev` from the machine running cosign. The other is to move the verification to another machine. Whichever you pick, the Helm chart or container image stays uninstalled and unrun for as long as the check fails.